**Marketplace lists and plugins with a missing marketplace**

`strictKnownMarketplaces` and `blockedMarketplaces` change how Claude Code treats a plugin whose marketplace (the catalog it comes from) can't be found. While any allowlist is set, or while the blocklist names any source other than `skills-dir`, such a plugin doesn't load. `/plugin` then shows the policy error for it, and the not-found error doesn't appear. The usual culprit is a stale `enabledPlugins` entry that refers to a marketplace nobody registered.